**Sessions** is the part of a self-hosted Claude Managed Agents server's browser console where you select a session and watch it. One limit applies: only administrators see a session that was started with the server API key. The terminal alternative takes the session's ID:

```bash
ant beta:sessions connect sesn_011CZkZAtmR3yMPDzynEDxu7
```

The session's status is visible in the console and in the output of this `ant` command.